Anthropic's guide "Scaling agentic coding across your organization" ends its chapter on measuring ROI (return on investment) by suggesting that the most compelling metric might be the simplest. It illustrates the idea with an example statement: "This task used to take our team a week. Now one engineer completes it in half a day." The suggestion follows the guide's lists of team measures and Claude Code's Activity Metrics.